**Q: When a screen share frame shows up in the Zoom Meeting SDK for Windows, how do I read its size and its pixel data?**

The SDK calls your delegate's `onRawDataFrameReceived` when a share frame arrives and passes a `YUVRawDataI420*`, a pointer to the frame. The screen share example in the partner-built Zoom plugin (Anthropic's knowledge-work-plugins repository) reads the dimensions with `GetStreamWidth()` and `GetStreamHeight()`. It gets the three image planes as separate `char*` buffers from `GetYBuffer()`, `GetUBuffer()` and `GetVBuffer()`. With the pointer named `data`, the calls look like this:

```cpp
unsigned int width = data->GetStreamWidth();
unsigned int height = data->GetStreamHeight();

char* yBuffer = data->GetYBuffer();
char* uBuffer = data->GetUBuffer();
char* vBuffer = data->GetVBuffer();
```